`anthropic_models` is a data source in the Anthropic Terraform provider, which is public beta software with the official source address `anthropics/anthropic`. A data source reads information without managing it, and this one returns Claude models in a read-only attribute named `items`. Two arguments shape the result, and both are optional: `max_items` caps how many entries are fetched, and `model_lifecycle` filters them by lifecycle stage.

```hcl
data "anthropic_models" "example" {
  max_items       = 10
  model_lifecycle = ["active"]
}
```